**Troubleshooting reference: four deployment failures in Zoom Windows Meeting SDK apps**

The Zoom plugin in Anthropic's knowledge-work-plugins GitHub repository includes a deployment guide, based on Zoom Windows Meeting SDK v6.7.2.26830, that pairs four common deployment problems with a cause and a fix.

| Symptom | Cause | Fix |
|---|---|---|
| "Missing DLL" errors | The Microsoft Visual C++ (VC++) runtime libraries were not included | Copy all required runtime DLLs to the app directory |
| Error 105035 | Protected SDK files were re-signed | Do not sign the protected files |
| The share function does not work after an upgrade | Old CPT components are still registered | Run `cptinstall.exe -uninstall` before installing the new version |
| The app works on the development machine but not on the target | The target lacks the VC++ redistributable | Bundle the runtime DLLs, or require installation of the VC++ 2019 Redistributable |

Two of the rows need more detail. The protected files behind Error 105035 are SDK files that cannot be re-signed or given new digital signatures, and there are eight of them:

```
CptControl.exe
CptHost.exe
CptInstall.exe
CptService.exe
CptShare.dll
zzhost.dll
zzplugin.dll
aomhost64.exe
```

The command that fixes sharing has conditions on how and when it runs. It needs administrator privileges, and it comes before the new version is installed:

```cmd
cptinstall.exe -uninstall
```

The first and last rows both concern the VC++ runtime. A "Missing DLL" message means that the runtime libraries were left out of the deployed app, while an app that runs only on the developer's computer points to a target machine without the redistributable.